**A while ago Claude Code said its fullscreen renderer "repeatedly failed to start". The warning is gone now, so why am I still stuck in classic mode?**

The silence doesn't mean that the fallback ended. After two failed starts of fullscreen rendering, the research preview display mode, Claude Code prints `Claude Code's fullscreen renderer has repeatedly failed to start on this machine`. From then on it stays in the classic renderer, and it prints nothing about the failure in those later sessions.

Two things end that state: updating Claude Code, or running `/tui fullscreen` inside a session. If you want to check the cause first, run `/tui` with no argument, and the `Current renderer` line will say whether a failed start is responsible.